The voice interface of a warehouse robot fleet reads the agent's words aloud, and a progress step advances only when the next piece of text arrives. The developer built it on the belief that everything the agent writes reaches the client as a message event. He now plans to let supervisors ask questions while long inventory scans run.

Async tools in Claude Managed Agents (beta, header `managed-agents-2026-04-01`) allow that: the agent keeps working and responding while tool calls run, and it makes those calls from short scripts that it writes. His belief doesn't carry over, though. In a session with async tools, a client shouldn't depend on an `agent.message` event for all of the agent's text. Such events still appear, for example as the reply to a `user.message`, and the interface can speak them. It shouldn't block on one or treat them as a complete record of the text.